A reconciliation specialist needs two views in TRES Finance: failed transactions lacking a fiat value in the first quarter of 2026, and the entire history of two company wallets.

The tres-ledger-link skill in the TRES Finance plugin for Claude Code has a worked example for each. The quarterly link combines `fromDate`, `toDate` and `dateType=Custom%20date` with two booleans:

```
https://<subdomain>.tres.finance/ledger?fromDate=2026-01-01&toDate=2026-03-31&dateType=Custom%20date&failedTransactions=true&missingFiat=true
```

The all-time link uses `dateType=All%20time` with comma-joined `internalAccounts` values, which are the numeric database IDs of org-owned wallets:

```
https://<subdomain>.tres.finance/ledger?dateType=All%20time&internalAccounts=12345,67890
```

The second link has no dates, because `fromDate` and `toDate` are ignored under `All%20time`. In the first, the booleans appear only because they are `true`. If she had said "Q1" without a year, the skill tells Claude to ask before generating the link.